The study app that Kenji is building on the Claude API has three buttons: summarize notes, make flashcards, write a quiz. Students can do nothing else, and he can sketch on paper what should happen after each click. He wonders whether Claude should be left to plan its own route.

A workflow is the better choice for Kenji. A workflow is a series of calls to Claude that solves a specific problem through predetermined steps, while an agent gives Claude a goal and tools and expects it to figure out the rest. Workflows fit when the developer can picture the exact flow or steps Claude should go through, or when the app's UX constrains users to a set of tasks. Either condition is enough, and Kenji meets both. He writes each button's steps in code as a predefined sequence of calls.